When an attorney asks Anthropic's employment-legal plugin to check open employee leaves for deadlines, Claude is told first to load an agent and then to run that agent's workflow in full. The agent is called `leave-tracker`. The instruction to load it is step one of the skill that shares its name, which the attorney starts with the command `/employment-legal:leave-tracker`.